**Admin API response field names under `2026-10-21`**

The Claude Admin API returns only new names for its renamed fields in API version `2026-10-21`; the old names no longer appear.

| Resource | Old | New |
| --- | --- | --- |
| RBAC groups | `roles` | `role_ids` |
| RBAC group members | `group_id` | `rbac_group_id` |
| RBAC roles | `name` | `display_name` |
| Organization and workspace rate limits | `group_type` | `group.type` |
| API keys | `workspace_id` | `scope` |

The last row is more than a rename, because `scope` holds different values than `workspace_id` did.